**Q: Finance wants Claude usage and spend totals. Should I add up records from the Compliance API?**

Look at the analytics APIs for that job. Anthropic provides two: the Claude Enterprise Analytics API and the Claude Code Analytics API. Both return aggregated usage and cost figures, and they're meant for IT, FinOps, and platform teams. The Compliance API serves security, legal, and compliance teams with per-event records. One such record is an Activity Feed entry of type `claude_chat_created`, which shows the actor and the time of a single event. Usage and cost totals point to an analytics API, while a question about who did what points to the Compliance API.